Where is the tool that created our certificate? A developer at a musical-instrument rental service asks this after taking over the link between Claude and the stock MCP (Model Context Protocol) server. He finds no separate image for it anywhere.

None is needed. In MCP tunnels on Claude Platform (research preview, request access), the setup component is the `setup` binary, and it ships inside the `mcp-proxy` image. Under programmatic access, the mode in which credentials are provisioned through Workload Identity Federation, it runs alongside the tunnel stack's two containers, cloudflared and the proxy. The same binary also provides `renew-cert`.

What he should look for depends on the deployment. Helm runs it as the setup Job, a pre-install hook. Compose defines it as the `setup` service, a profile. Colleagues may also call it the setup hook or setup CLI. In the manual flow it doesn't run.